**My agent rewrites its system prompt every turn, and now the Claude API says `The block is bound to a different conversation`. What did I break?**

That error comes from preserved thinking, the feature that decides whether Claude can use thinking blocks you send back. On models that have it, for example Claude Opus 5.5, each thinking block is tied to everything before it: `system`, `tools` and all earlier messages. The prefix check tests that this content is unchanged.

Rewriting the system prompt makes the blocks after it fail the check, and the request can get a 400 error. Changing `tools` or editing an earlier message has the same effect. Have your code only add to the conversation and leave what was already sent as it is.